**Why an MCP client receives no prompt-change notifications**

Suppose a Model Context Protocol (MCP) client opens a notification channel with these selections:

```json
"notifications": {
  "toolsListChanged": true,
  "resourcesListChanged": false
}
```

The server may not send prompt list changes, since `promptsListChanged` is omitted, nor resource list changes, since that field is `false`. Leaving a field out and disabling it have the same effect. This is the opt-in rule for `subscriptions/listen` in SEP-2575 ("Make MCP Stateless", Final, created 2025-06-18), under which each type must be requested explicitly. Later revisions are recorded in the current specification.